A coding assistant built on the Claude API might want web search to draw only on its own site and the Python documentation. The developer lists those domains on the tool object, dropping the HTTP/HTTPS scheme:

```json
{"type": "web_search_20250305", "name": "web_search", "allowed_domains": ["example.com", "docs.python.org"]}
```

Server tools that access the web also accept a list of domains to shut out. Using the two lists in the same request is not permitted, so the developer picks either `allowed_domains` or `blocked_domains`.